**We use Claude Platform on AWS. I was planning a script against the Claude Code Analytics API; same endpoint as everyone else, right?**

That plan needs to change. The Claude Code Analytics API, the Admin API endpoint at `/v1/organizations/usage_report/claude_code` that returns daily aggregated Claude Code metrics, is available on the Claude API. On Claude Platform on AWS you use a different route: open the Claude Console and go to the **Usage** page to see your Claude Code usage.

So the choice follows the platform. Organizations on the Claude API can call the analytics endpoint with Admin API credentials, while those on Claude Platform on AWS read their usage in the Console.